A café owner had Claude Duet, the research preview of Claude, buy supplies with her approval, and several things went wrong at once. Whom she contacts depends on the problem.

The late box of cups goes to the store she bought from, which handles order status, delivery, returns, and product refunds. For a puzzling charge from Link, Stripe's digital wallet, or trouble with her Link account, she selects "Get help" in the Link app or visits Link support. A charge or account problem with Shop Pay, Shopify's wallet, belongs to Shop support. The last issue is that Claude Duet picked medium lids when she meant large. When it chooses a different product, store, or option than intended, she contacts Claude support.